The Claude Academy connector's search index refreshes with each release of the academy.claude.com site, so very new content can lag briefly before Claude finds it. Search also covers English content only. When Claude says it cannot find something that is on the site, try a broader keyword, or give Claude the page URL and ask it to read that page.